Amara leads a platform team and has a planning meeting coming up. She suspects the company is sending in data nobody watches or reads, and she wants to know where errors pile up across the organization.

Claude can answer coverage questions of this kind through the Bronto connector. Amara can ask which datasets are ingesting but unmonitored, which are heavily ingested but never searched, which have gone stale, and where errors are concentrated. Bronto's listing says Claude can audit monitoring, search and ingestion coverage for each dataset, and can pull org-wide error summaries at no search cost. A practical order for Amara is to ask for the per-dataset audit first, then request the error summary to see which unmonitored datasets also sit where the errors are.